**Q: When Claude Code moves into a git worktree that has its own deny rules, do they take effect? Also, on Windows, PowerShell went away right after Claude entered one.**

They take effect on entry, and that may explain the PowerShell loss too. Claude Code 2.1.361 (January 6, 2027) changed the `EnterWorktree` tool to apply the worktree's `permissions.deny` rules when Claude enters it. The tool also names the rules, with one gap: edit rules are applied but aren't named.

On Windows there's a side effect to know about. A Bash deny rule in the worktree turns PowerShell off. Look through the worktree's `permissions.deny` rules for a Bash entry, since that would account for what you saw.